**On Claude Opus 4.6 with a manual budget: how urgent is the switch?**

*Nothing is broken today. Do I have to touch it?*

You aren't forced to yet. The Claude API accepts extended thinking, the mode where you set `budget_tokens` yourself, on three models that can also use adaptive thinking: Claude Opus 4.6, Claude Sonnet 4.6, and Claude Mythos Preview. On the two Claude 4.6 models, though, extended thinking is deprecated, so a move is worth considering.

Two further points favor switching to `thinking: {type: "adaptive"}`, where Claude decides when and how much to think. Adaptive thinking reliably performs better in Anthropic's evaluations. And if you later upgrade to a Claude 4.7 or later model, `budget_tokens` returns a 400 error, so the change becomes mandatory at that point.